**Q: I saved an effort level in Claude Code long ago, back when it was one setting for everything. That carries over to Opus 5.5, doesn't it?**

It doesn't. Claude Code 2.1.280 changed how those older saved levels are treated. An effort level saved before the `/effort` command became per-model no longer applied to newly released models such as Opus 5.5. Those models start at their own default effort and stay there until you pick a level. If you want Opus 5.5 to run at a particular effort, select that model and choose the level with `/effort`, since your earlier saved choice won't reach it.